**Keeping a cURL test from displacing federation**

You exchange a workload's identity token for an access token, planning to try one Claude API request with cURL, perhaps creating a Managed Agents session (beta). Where you export that token matters. In any shell that has the variable set, its value wins over your Workload Identity Federation settings. Limit the export to the single shell used for the cURL request so that other environments keep using federation. The variable with this precedence is `ANTHROPIC_AUTH_TOKEN`.